# Briefing: limits built into patent charts from /claim-chart

**Subject.** `/claim-chart` is a skill in the litigation-legal plugin of Anthropic's claude-for-legal repository. Its patent mode has infringement, invalidity and review sub-modes, and it carries guardrails of its own in addition to the skill's shared ones.

**Status of the output.** A chart from the skill is a draft, not a contention. The guardrails tie this to Rule 11 and Patent Local Rules, under which infringement and invalidity contentions need a reasonable inquiry and a non-frivolous basis.

**Where Claude withholds an opinion.** On an infringement chart, Step 5 has Claude flag four matters without opining on them: willfulness, divided or joint infringement under §271(a), inducement under §271(b), and contributory infringement under §271(c), which involves a component especially made for infringing use.

**What each row must disclose.** When a mapping depends on the construction of a disputed claim term, the row names the construction it assumes and the one under which it fails. Doctrine-of-equivalents (DOE) mappings are not treated as equal to literal ones, and prosecution history estoppel and dedication-to-the-public risks are flagged element by element. Induced and contributory theories stay out of the direct-infringement rows.

**How an existing chart is tested.** The review sub-mode runs Step 7, the audit. Five questions go to every row: whether the mapping is supported, whether the pin cite (the pinpoint citation to the evidence) is accurate, whether the element is fully accounted for, what the strongest counter is, and what rebuttal opportunity exists. Each row receives a verdict of `supported`, `weak` or `unsupported`, and the output also lists the chart's vulnerabilities.